# Scenario Walkthrough: Assembling Records from Several Providers in HealthEx for Claude

Patients who coordinate care across multiple providers are among the main audiences for the HealthEx connector, which links Claude to personal health records for Pro, Max, and Ultra users in the United States. Consider Marcus, who is seeking a second opinion and has been seen at four places.

By the time HealthEx shows him a list of health systems, Marcus has passed CLEAR-powered identity verification and given explicit, revocable consent. Both are required before clinical records are retrieved, and his biometric and ID information is not shared with Claude.

HealthEx has automatically found records at three systems, and he handles them one at a time.

- **The hospital** runs on EPIC. After he logs in, the portal asks him to consent to the provider giving HealthEx access. Every data set is checked by default, so he unselects one that he prefers to leave out. He is then required to choose a duration, and he may pick any timeframe.
- **The primary care practice** presents its own login and its own consent request, which is a normal part of the flow at each portal.
- **An old urgent care clinic** has a login that he no longer has. He chooses Skip Records from this Provider, the option for unavailable logins or unwanted records.

His specialist's clinic was not found automatically. Marcus selects Add a Provider and searches for the clinic's name, and the locations nearest to him are listed first. He picks the right one and logs in. Had more providers been missing, he could have repeated the search and login for as many as needed to complete his set of records.